**Q: Can a Claude Code subagent call `ListAgents`?**

It depends on where the subagent runs and on the session. `ListAgents` goes through Claude Code's subagent tool filters like any other built-in tool. A foreground subagent inherits it in sessions where cross-session messaging is enabled. A background subagent doesn't keep it.

Since subagents run in the background by default, expect the tool to be missing unless yours runs in the foreground. Naming it in the `tools` field isn't a dependable fix for a background subagent: Claude Code removes most built-in tools outside the background keep-list whether they're inherited or listed, and reports no error unless the `tools` list ends up resolving to nothing.